Sam is filling in the file that lists his team's Claude Code plugins. The file sits at `my-marketplace/.claude-plugin/marketplace.json`, and his plugin sits at `my-marketplace/plugins/my-first-plugin`. Out of habit he counts from the file's own folder and types a path that climbs up one level with `..`. Running `claude plugin validate` then reports the entry as invalid.

In a Claude Code plugin marketplace, an entry's `source` path is written from the marketplace root. The root is the directory that contains `.claude-plugin/`, which here is `my-marketplace/`. The path doesn't start inside `.claude-plugin/`, so there is nothing to climb out of. Sam's entry should read:

```json
{
  "name": "my-first-plugin",
  "source": "./plugins/my-first-plugin"
}
```

The `./plugins/` part is reached directly from `my-marketplace/`, so the path needs no `..` at all.